**Q: My dashboard counts `design_project_viewed` events from the Compliance API to see who opens Claude Design projects. I still get the old ones, but nothing new shows up. Did I break my filter?**

A: Your filter is probably fine. The `design_project_viewed` activity type is retired, and reads of Claude Design project content are no longer recorded. Events of this type can still appear in `GET /v1/compliance/activities` for reads that happened while the type was active, which explains the older entries. On those historical events, the actor is the reader, and the `surface` field says what kind of read it was: a project open, a full-content read, a single-file read, a saved-version read, or an export request. New reads won't add to your count.